**Slipping an instruction in before the tool result comes back**

*I've built plenty of agent loops. With the Claude Messages API, I assumed I could drop a system message right after Claude's `tool_use` block so that it frames the `tool_result` that follows. Is that fine?*

That position returns a 400 error. A mid-conversation `role: "system"` message that carries content (`text`, `tool_addition`, or `tool_removal` blocks) cannot sit between a `tool_use` block and its matching `tool_result`. A second rule governs what comes after the message: it has to be followed by an `assistant` turn or be the final entry in `messages`, so a `user` turn directly behind it is rejected too. On a model that supports the feature, send the user turn with the `tool_result` blocks first, then append the system message and let it end the array.